Getting a summary of a stored document and then keeping Claude's output alongside other files are both possible when Claude is connected to Dropbox. Summaries and reading apply to supported file content, so the feature carries that condition. Whatever Claude generates can be written straight into Dropbox. The Dropbox plugin for Claude, found in the Claude plugin marketplace, lists both capabilities among its key features.